Meera runs a small chain of bakeries and already uses Claude for drafting supplier emails. She wonders whether she can also ask Claude about her card sales and payments without opening a separate dashboard. Her shops take payments through Pine Labs.

The Claude plugin marketplace has a connector for this, listed there as "Pinelabs one". Pine Labs One links Claude to a merchant's authenticated Pine Labs account, meaning the account she has signed in to. From her Pine Labs One merchant account, it gives Claude a view of transactions, settlements, stores, POS (point-of-sale) support and PineAI workflows. To set it up, Meera opens the Pinelabs one listing in the marketplace and chooses "Add to Claude".